For a user with nothing to expose yet, an Anthropic MCP tunnel can be checked against a small Python server offering a single `hello` tool, registered with `@mcp.tool()`. The script imports `FastMCP` from `mcp.server.fastmcp`, builds the server with `FastMCP("hello-server", host="0.0.0.0", port=9000)` and starts it with `mcp.run(transport="streamable-http")`. Docker Compose runs it like this:

```yaml
  hello-mcp:
    image: python:3.13-slim
    working_dir: /app
    volumes:
      - ./hello_server.py:/app/hello_server.py:ro
    command: sh -c "pip install --quiet mcp && python hello_server.py"
    restart: unless-stopped
```

The file is `hello_server.py`, scaffolded by the mcp-tunnels plugin's `/create-docker-mcp-tunnel` command.